A recruiter at an engineering firm is about to send an offer to a candidate in a state where the firm rarely hires. The letter comes with a clause limiting where the candidate could work after leaving, and the recruiter asks employment counsel, Ingrid, whether it holds up there.

Ingrid has the Employment Legal plugin for Claude, whose hiring-review skill reviews an offer letter and any restrictive covenants, the contract terms that limit what an employee may do. A jurisdiction check is included in the review. The substantive rules that the skill deals with include covenant enforceability, pay transparency, salary-history limits and exemption criteria. Covenant enforceability is the recruiter's exact question, so Ingrid runs hiring-review on both the letter and the covenant before the offer goes out.